**Timeline: Orderful ships 753 support from a Slack thread**

Orderful is an EDI platform that links companies with their trading partners through an API or straight from the browser. "The Claude Tag guide for startups" (November 13, 2026) recounts how it used Claude Tag, Claude working inside Slack with connected tools, to clear a stalled request.

- **Beforehand.** Orderful's web app did not support one document type, the 753. The request had sat in the backlog, and shipments for one large retailer were delayed.
- **The Slack exchange.** An account manager followed up, and the PM wrote: "@Claude, you should build one."
- **Claude's response.** Claude asked for real examples of the document so it could build to the actual format, then opened a draft pull request (PR) adding 753 support.
- **The next morning.** Claude filed a ticket for the 754, the retailer's response document, and opened a second PR.
- **About two days after the exchange.** Both changes were in production.

Claude's request for samples resembles a rule in the guide's starter instruction for Thread to PR channels, which asks Claude to request missing details or a real example instead of guessing. That instruction also has Claude handle each item in its own thread, look for an existing ticket and read related code first, and open a draft PR, with a summary of the change and its testing, only when the work is small and contained. Claude is told never to merge, since a person reviews and approves, and to explain and suggest a ticket when a change is too big or risky.

Orderful's CTO, Piers MacDonald, said work that once took weeks or months took only a Slack conversation, and that light features with hard-to-prove value now have a way out of the backlog. The guide reports that many interviewed startups used Claude Tag for "light and delight" features and quick-to-review papercuts.